**`allowed_hosts` and `path_prefixes` in the response**

`allowed_hosts` and `path_prefixes` are two arrays that express where a Claude Tag Bundle credential, a secret for an outside service, is sent. The first lists hosts and the second lists the starts of paths. The example response of Update Bundle Credential, a beta endpoint of the Claude API, has one entry in each:

```json
"allowed_hosts": ["api.example.com"],
"path_prefixes": ["/api/v1/"]
```